**Batch actions compared with parallel tool use**

Parallel tool use and batch actions share a response shape, several `tool_use` blocks in one assistant turn, yet they execute differently. A batch from Claude's browser use tool (`browser_toolset_20260801`) runs in order, one block after another, not concurrently. The first failing call ends execution and gets a result holding your application's own error text. Every call after it is answered with `is_error: true` and exactly this text:

```text
Not executed: an earlier action in this turn failed.
```